A junior developer at a Zoom partner is building a sales dashboard. The sales director wants one tab for customers who are still trying the product and another for those who already pay, and the developer had assumed that one request would cover both groups.

The Zoom Commerce API lists them through two separate endpoints. `getAllTrialSubscriptions` gets the trial subscriptions for a Zoom partner, and `getAllSubscriptions` gets the paid ones:

```
GET https://api.zoom.us/v2/commerce/trials
GET https://api.zoom.us/v2/commerce/subscriptions
```

The trial tab therefore calls `GET /commerce/trials`, and the paid tab calls `GET /commerce/subscriptions`. In `commerce.md`, the Commerce reference of the partner-built Zoom plugin in anthropics/knowledge-work-plugins, both operations are filed under the Subscription tag even though their paths differ. Because scope names are defined per operation, the developer looks up the scopes for each on the Zoom API Hub.